**The top-level shape of a List Bundle Domains response**

Oluwaseun is writing type definitions for a small tool that reads the allowed and blocked hosts of a Claude Tag Bundle. He assumed that the reply would be a bare array, and he wants to confirm this before writing the parser.

The beta Claude API endpoint List Bundle Domains returns an object with two fields. The first is `data`, an array of `BetaClaudeTagBundleDomain` objects. It holds only the Bundle Domains on the current page, ordered newest first. The second is `next_page`, which is either a string cursor for the following page or null on the last page.

```json
{
  "data": [],
  "next_page": null
}
```

The skeleton above shows the two keys with the entries omitted. Oluwaseun types `data` as a list and `next_page` as a nullable string, then iterates over `data` rather than over the response itself.